Three models must be available in a cloud provider account before scanning: Claude Opus 4.8 (the `default_opus_model` input), Claude Sonnet 5 (the `default_sonnet_model` input) and Claude Fable 5.2. Fable 5.2 carries out the scan itself unless `model` points elsewhere. A team that wants to begin without Fable can copy the value of `default_opus_model` into `model:`. This requirement belongs to the cloud provider setup of the Claude Security Plugin's GitHub Action.